Grace, a platform engineer, has three scripts that leave remarks about tool results for Claude Code's auto mode classifier. Some remarks arrive cut short and others vanish.

Her scripts are `PostToolUse` hooks returning `classifierContext` (v2.1.236 or later), and Claude Code limits how these notes are delivered. The notes for one tool call are capped at 2,000 characters and the rest is truncated. All hooks that respond to the call share that cap, so her three scripts draw on the same allowance.

Only synchronous responses count. The field is ignored when a hook runs in the background, because that response arrives after Claude Code has recorded the tool result. Notes attached to calls to some read-only tools, including `Read`, `Grep` and `Glob`, are discarded as well.